A CFO weighing a new loan asks his team to color the forecast so he can see in which years borrowing looks heavy.

The 3-statement-model skill in Anthropic's anthropics/financial-services repository sets green, yellow and red thresholds for three leverage metrics. Total Debt / EBITDA is green below 2.5x, yellow from 2.5x to 4.0x and red above 4.0x. Net Debt / EBITDA uses tighter cutoffs: green below 2.0x, yellow from 2.0x to 3.5x and red above 3.5x. Debt / Total Cap is expressed as a percentage, green below 40%, yellow from 40% to 60% and red above 60%.

For all three, lower values earn green. A forecast year with Total Debt / EBITDA of 3.0x is colored yellow, while Net Debt / EBITDA of 3.8x is colored red.